**Q: I'm reading through the Claude for Healthcare plugin and trying to see how the pieces connect. How do the contracts and fhir skills each use doc-extract?**

They reach it in different ways. In Anthropic's Claude for Healthcare plugin, doc-extract is the shared document-to-text skill. The contracts skill, which answers questions across a corpus of contract documents, consumes it by importing its functions:

```ts
import { extract, resolveLit } from "../doc-extract/scripts/extract";
```

The contracts skill's ingest caching stays on the contracts side, which matches doc-extract's design of writing nothing to disk and leaving caching to callers. Other skills, such as fhir, invoke doc-extract's `scripts/extract.ts` directly.